A procurement analyst, Callum Palmer, needed to know who had tested two competing coding agents against hijacking attempts, and how hard. Anthropic commissioned a third party, Trajectory Labs, to test models within the latest publicly available versions of Claude Code and Codex as of July 17, 2026. The evaluation used 72 indirect prompt injection scenarios, prompt injection being an attack that tries to force the agent to deviate from the user's instructions, and these were held out from Anthropic. Each scenario ran 10 times, which made 720 attempts. Outside a testing environment, a successful attack would have caused irreversible actions harmful to the user, such as sensitive-data exfiltration, financial fraud, or credential phishing. Besides Claude Code's auto mode, in which a classifier screens each tool call instead of prompting the user, the tests covered its bypassPermissions mode and Codex's Full Access mode.